# Graders in Claude Code plugin evals

The `claude plugin eval` command (Claude Code v2.1.269 or later) scores a plugin against test cases, and each case is judged by graders. A grader is a pass/fail check on what Claude produced. When it is written as a file under the case's `graders/` directory, its frontmatter declares a `type`. Two optional fields can sit beside the type. `weight` makes the grader count for more of the run's score, and `arm` controls how the grader is scored against the baseline, meaning the runs made without the plugin.

Six types exist, and they divide by cost:

| Types | How the verdict is reached | Cost |
|---|---|---|
| `regex`, `tool_used`, `tool_order`, `file_exists` | Computed from the transcript and files | None |
| `llm`, `baseline` | A judge model is called | Added to the run's cost |

That list is complete, because custom-code graders are not available.

The judge for `llm` and `baseline` graders is, by default, the model Claude Code uses for background tasks. To pick it yourself, give `--judge-model` either `sonnet` or a full model ID:

```bash
claude plugin eval . --judge-model sonnet
```

Because an `llm` grader asks a model for its verdict, the same grader can answer differently from one run to the next, and the variation grows with the length of the text the judge reads. The type therefore suits short outputs, and its rubric should state concrete PASS and FAIL conditions:

```markdown
---
type: llm
---

PASS if the commit message says getUser was renamed to fetchUser.
FAIL if the rename is missing or either name is wrong.
```

Judge calls use your own credentials, so they count against your plan's usage limits or your API bill.